**Two customers share one agent definition but have separate logins for the same MCP server. Must I clone the agent for each?**

One agent is enough. Claude Managed Agents (beta) keeps secrets out of the agent definition, which declares Model Context Protocol (MCP) servers by name and URL only. Credentials live in vaults: collections of credentials that you register once and afterward refer to by ID. Each session names its vaults in the `vault_ids` list at creation, so every session can authenticate with its own credentials. With the Python SDK, where `vault` is the vault registered for that customer:

```python
session = client.beta.sessions.create(
    agent=agent.id,
    environment_id=environment.id,
    vault_ids=[vault.id],
)
```

On Amazon Bedrock the setup differs, since AgentCore Gateways replace server URLs there.